`starting_at` is the required query parameter of `GET /v1/organizations/cost_report`, the Claude API's legacy cost report endpoint. It takes an RFC 3339 timestamp, and the response holds the time buckets that start on or after that moment. Each bucket is snapped to the start of the minute, hour or day in UTC. Its optional partner `ending_at`, also an RFC 3339 timestamp, keeps only the buckets that end before the time given.

```bash
curl -G https://api.anthropic.com/v1/organizations/cost_report \
    -H 'anthropic-version: 2026-10-21' \
    -H "Authorization: Bearer $ANTHROPIC_API_KEY" \
    -d 'starting_at=2025-08-01T00:00:00Z'
```